A public library's overdue-notice drafts stopped appearing on Tuesday. A day earlier, someone tidying up had archived a vault, which held the credential for the catalog's MCP server.

The drafts come from a scheduled deployment on self-hosted Claude Managed Agents, which starts sessions on a schedule. The server pauses such a deployment when something it depends on, for example an environment or a vault, is archived or can't be found. A blocked MCP server host pauses it too.

To get the notices flowing, check the scheduled deployment's runs for the error first. If its state is paused, the person who created it has to correct that error and then unpause it. Waiting for the next scheduled time isn't the fix; both steps are needed.